Grading a stack of chess games takes an analysis agent a long time, and the coach who built it wants her server told about major changes without polling. Before committing, she needs to know where such notifications exist and what they attach to.

Claude Managed Agents webhooks fit. Two platforms are listed as supporting them: the Claude API and Claude Platform on AWS. On both, Managed Agents is the only API listed, with beta status and all models, so the analysis should run as a Managed Agents session on one of those platforms.

The required beta header is `managed-agents-2026-04-01`. She registers an endpoint and subscribes it to event types such as `session.status_run_started` and `session.status_idled` before starting any session. An event emitted while no endpoint is subscribed to its type is never delivered or backfilled.